**Q: I've heard that the PowerPoint (By Anthropic) extension can only add things to slides, with no way to read what's on one or remove one. True?**

That's mistaken. Among the slide and content tools of the PowerPoint (By Anthropic) extension, `get_slide_content` retrieves what a slide contains and `delete_slide` removes a slide. The group has six tools in all. The remaining four do the adding and setting: `add_slide`, `set_slide_title`, `add_text_to_slide` and `insert_image`. Going by those names, Claude has tools to add a slide, give it a title, place text and an image on it, read its content and delete it. The extension works with Microsoft PowerPoint on macOS via AppleScript automation, and it requires your explicit permission through macOS security prompts before accessing the application.